On his first week at a sales agency, a trainee wants to add prospects to an outreach campaign in Apollo.io. He doesn't know what to type, and he can't remember what the team's campaigns are called.

The Apollo plugin for Claude Code and Cowork has a user-invocable skill, `sequence-load`, whose argument is targeting criteria plus a sequence name. A sequence is Apollo's outreach campaign. Two of the skill's sample commands show the pattern:

```
/apollo:sequence-load add 20 VP Sales at SaaS companies to my "Q1 Outbound" sequence
/apollo:sequence-load SDR managers at fintech startups → Cold Outreach v2
```

To learn the names first, he runs this:

```
/apollo:sequence-load list sequences
```

With that input, the skill skips past parsing targeting criteria and shows all available sequences. He can then pick a name and write a full command describing the people he wants.